`next(request, cancellationToken)` in C# and `nextClient.execute(request, requestOptions)` in Java are the forwarding calls of Anthropic SDK middleware in those two languages. A forwarding call hands the request from a middleware (code that intercepts requests and responses) to the next handler. These two take a second argument alongside the request. The remaining SDKs pass the request alone:

| SDK | Forwarding call |
|---|---|
| Python | `call_next(request)` |
| TypeScript | `next(request)` |
| Go | `next(req)` |
| PHP | `$next($request)` |
| Ruby | `call_next.call(request)` |
| Rust | `next.run(request)` |